Swapping anthropic.com for claude.com while keeping the subdomain describes what happened to two sites in the Claude rebrand of September 16, 2025. The documentation went from docs.anthropic.com to docs.claude.com, and the help site went from support.anthropic.com to support.claude.com. Their names changed in step: Anthropic Help Center was renamed Claude Help Center, and Anthropic Docs was renamed Claude Docs.